Site foremen dictate daily logs into a construction assistant written in C#. Months ago the team measured its prompts on Claude Opus 4.6, then fixed two numbers: a token limit for each reply, and a conversation size at which older history gets condensed.

Those measurements may be too low for Claude Fable 5.2, because the same text can take more tokens than it did on Claude Opus 4.6 or earlier. The order of work matters. Recount the prompts first, then revisit `max_tokens` and any compaction triggers, such as the team's size threshold.

In the C# and Go SDKs the limit is named `MaxTokens`, and in the Java and PHP SDKs it is `maxTokens`. On Claude Fable 5.2 it covers thinking plus response text, which is a second reason to reconsider the old value.